`alg` is a field in an ID token's header that names the algorithm used to sign the token. For Sign in with Claude, which is in beta, it holds ES256 or RS256. It is the first thing to look at when a library or service rejects the token: read `alg`, then compare it with the algorithm the library or service is expecting. A difference between them means the mismatch needs to be fixed.